**Comparison: two Claude assistants described in September 2023**

When Anthropic announced Claude's general availability on Amazon Bedrock on September 28, 2023, it described two assistants. Neither description named a Claude model version.

| | E-commerce chat assistant | Investment Analyst Assistant |
|---|---|---|
| Status | An illustrative example | An upcoming tool at Bridgewater Associates |
| Described by | Anthropic | Aaron Linsky, CTO - AI/ML at Bridgewater Associates |
| Built with | Claude and Agents for Amazon Bedrock, then in preview | Claude on Amazon Bedrock |
| Users | Customers of an e-commerce app | Analysts at the asset management firm |

**Tasks.** The shopping assistant in Anthropic's example goes past querying product inventory and helps customers update orders, make exchanges and look up relevant user manuals. Bridgewater's assistant, in Linsky's description, takes basic instructions, generates Python code, works through errors, and outputs charts and tables much as a first or second-year analyst would.

**Getting more detail from the user.** Both accounts include a way to gather missing information. Anthropic said Agents for Amazon Bedrock lets Claude act as an agent that carries on conversations to collect additional details, in addition to understanding requests, splitting complex tasks into multiple steps, looking up information and taking actions to fulfill requests. Linsky said that the Investment Analyst Assistant, when it is not certain which path to take, asks clarifying questions before it attempts to execute.